**How do I get one of these for my own team?**

If you mean a Claude Code Productivity Report like the sample in Anthropic's anthropics/claude-code-monitoring-guide repository on GitHub, use the prompt template in `report-generation-prompt.md`. The sample report, sample-report-output.md, points to that file directly: "To generate your own report, use the prompt template in report-generation-prompt.md." The sample itself was produced by Claude Code from two inputs, telemetry metrics and the Linear MCP integration, which supplies issue-tracking data from Linear. Its contents are sample data, so it shows the format of the report, while the prompt template is the starting point for producing one from your own team's metrics.